"What did I call the sign-in for the brewery client?" Noor is a freelancer who writes Claude API prototypes for several small businesses, and she has signed in to the `ant` CLI under a different name for each client's workspace. Today she needs to run a command for a taproom menu generator, and she can't remember whether she typed `brewery` or `taproom`.

Each saved sign-in in the `ant` CLI belongs to a profile, and one command lists the profiles:

```bash
ant profile list
```

Checking beats guessing, because with the latest version of `ant`, API requests fail when `--profile` names a profile that doesn't exist. Once Noor has the exact name, she can use it for a single command or make it the active profile, which is the one used whenever a command names none:

```bash
ant --profile taproom models list
ant profile activate taproom
```